**Which Claude models can write 300k tokens in one response, and what do I have to switch on?**

Two things are required: the Message Batches API and the beta header `output-300k-2026-03-24`. With both in place, Claude Sonnet 5.5 supports up to 300k output tokens. On the synchronous Messages API, its limit stays at 128K.

The same beta header raises batch output to as much as 300k tokens on these models too:

- Opus: Claude Opus 5.5, Claude Opus 5, Claude Opus 4.8, Claude Opus 4.7 and Claude Opus 4.6
- Sonnet: Claude Sonnet 5 and Claude Sonnet 4.6
- Haiku: Claude Haiku 5.5

Keep in mind that the 300k limit is a beta capability and applies to batch requests.